**Our organization blocks moving Claude Science app work into Claude. Does that mean my projects get wiped?**

Your work won't be deleted. Everything from the standalone Claude Science app stays on the computer or server where you used the app. What you lose is the ability to open it in the app, which ends after December 16, 2026, or January 8, 2027 for Enterprise.

The first step is to ask your admin whether they can allow adding app work to Claude. Some can't: a small number of organizations don't have this option yet because of their data and compliance configuration. If you still have access to the standalone app, download what you need. After access ends, you can copy your files without the app.